A folder of plugins passed to Claude Code's `--plugin-dir` flag (v2.1.265 or later), such as `--plugin-dir ./plugins`, is loaded subfolder by subfolder. Each immediate subfolder becomes a separate plugin if it has a `.claude-plugin/plugin.json` manifest and its name has no leading `.`. Claude Code skips everything else in the folder without an error. If a plugin doesn't load, check its subfolder's name and its manifest.